**Timeouts for commands and SessionStart hooks in cloud sessions**

In Claude Code cloud sessions, which run on cloud infrastructure, two kinds of work are subject to default timeouts: the commands Claude runs, and SessionStart hooks. Hooks are scripts that run at session lifecycle events. These timeouts are defaults and not fixed ceilings, so you can change them. They are among the time limits to account for before depending on cloud sessions for a workflow.